To downgrade `acme/api` from writable to read-only in a Claude Tag Bundle, take it out of the write access list and put it in the read-only list within the same request. Overlap between the two is not allowed, so an `owner/*` wildcard covering the repository must be replaced as well. The beta Claude Tag API, limited to Claude Enterprise organizations, does this through `update` in Python:

```python
result = client.beta.organization.claude_tag.bundles.repositories.update(
    "capp_011CZkZjLP1cWxj5EtMmdgbq",
    repositories=["acme-labs/*", "acme/web"],
    read_only_repositories=["acme/api", "acme/docs"],
)

for repository in result.read_only_repositories:
    print(repository)
```